`stop_reason` reports why generation ended, and its values mostly survive the move from Text Completions to the Claude Messages API. `"stop_sequence"` and `"max_tokens"` both carry over. The new value is `"end_turn"`, which marks a normal completion. The move is required for projects on the `anthropic` Python SDK 1.x, which removed `client.completions.create()` in favor of `client.messages.create()`.